**Briefing: why a local recording listener contains cloud and smart recording methods**

*Subject.* The Zoom plugin's Windows guide to local recording with the Meeting SDK, found in the meeting-sdk skill of anthropics/knowledge-work-plugins, opens its steps with a recording event listener. That listener is a C++ class, `MeetingRecordingCtrlEventListener` in the example, which derives from `ZOOMSDK::IMeetingRecordingCtrlEvent` and overrides the interface's virtual callbacks.

*Main point.* The interface covers more than local recording, and the example overrides the cloud and smart recording callbacks too, although some of them do no work.

*Cloud callbacks.* Three of them concern requests and storage. `onRequestCloudRecordingResponse(RequestStartCloudRecordingStatus)` carries the response to a cloud recording permission request. `onStartCloudRecordingRequested(IRequestStartCloudRecordingHandler*)` runs when the host receives a cloud recording request. `onCloudRecordingStorageFull(time_t gracePeriodDate)` warns that cloud storage is full. The example gives each of these a single line of logging.

*Layout and smart recording callbacks.* `onCustomizedLocalRecordingSourceNotification(ICustomizedLocalRecordingLayoutHelper*)` serves custom UI recording layouts. Smart recording has two methods, `onEnableAndStartSmartRecordingRequested(IRequestEnableAndStartSmartRecordingHandler*)` and `onSmartRecordingEnableActionCallback(ISmartRecordingEnableActionHandler*)`. All three are left empty in the example, with only a comment in the body:

```cpp
void MeetingRecordingCtrlEventListener::onCustomizedLocalRecordingSourceNotification(
    ICustomizedLocalRecordingLayoutHelper* layout_helper
) {
    // Used for custom UI recording layout
}

void MeetingRecordingCtrlEventListener::onEnableAndStartSmartRecordingRequested(
    IRequestEnableAndStartSmartRecordingHandler* handler
) {
    // Smart recording feature request
}

void MeetingRecordingCtrlEventListener::onSmartRecordingEnableActionCallback(
    ISmartRecordingEnableActionHandler* handler
) {
    // Smart recording enable action
}
```